Money laundering and fraud investigations are examples of advanced customer operations use cases in financial services. According to an Anthropic case study, a small European company that automates support for financial institutions can take on this kind of work because Claude serves as its core AI foundation. The company profiled in that case study is Gradient Labs.